StopWork is the Claude Managed Agents (beta) operation that stops a claimed work item in a self-hosted environment. Its path contains two identifiers, the environment ID and the work ID, and it uses `x-api-key` authentication.

```
POST /v1/environments/{environment_id}/work/{work_id}/stop
```

The Python and TypeScript SDKs provide it as `client.beta.environments.work.stop`.